An administrator who wants to decide where Claude Code gets its skills, agents, and plugins has several entry points to close. Plugins can come from a marketplace or from an engineer's claude.ai account, startup flags can sideload a plugin, agent, or MCP config for one run, and skills or agents can sit in a home directory or a repo's `.claude/` folder. Managed settings, the admin-owned policy, provide one key per entry point: `strictKnownMarketplaces` for marketplaces, `syncClaudeAiPlugins` for the claude.ai account, `disableSideloadFlags` for the flags, and `strictPluginOnlyCustomization` for home and repo folders.